`output-300k-2026-03-24` is a beta header for the Message Batches API that permits up to 300k output tokens. The models that support it are Claude Opus 5.5, Claude Opus 5, Claude Sonnet 5.5, Claude Sonnet 5, Claude Haiku 5.5, Claude Opus 4.8, Claude Opus 4.7, Claude Opus 4.6 and Claude Sonnet 4.6. Claude Haiku 4.5 does not appear in that list.